**`X-Forwarded-For` and IPv6 ports in front of the Claude apps gateway**

`X-Forwarded-For` is the header the Claude apps gateway trusts from peers listed in `listen.trusted_proxies` to record the real client IP. One format causes trouble: an IPv6 address with a port appended and no brackets around the address. The gateway may read such an entry as a different address, or it may not read it at all. If a proxy writes entries this way, turn off that proxy's port option.